Two departments at a regional museum share one Linux VM. Ticket sales are already reachable from claude.ai, and a second engineer is about to paste the same starting commands for the collections catalog.

For an MCP tunnel in Claude Enterprise deployed with Docker Compose, these commands create the deployment directory and its `data` directory:

```bash
mkdir -p mcp-tunnel/config && cd mcp-tunnel
sudo install -d -m 0700 -o 65532 -g 65532 data
```

The second command sets mode `0700` with owner and group `65532`, the IDs that the stack's containers run as. The remaining commands run from the deployment directory.

The second engineer should check the VM first. If it already runs a tunnel stack from a directory named `mcp-tunnel`, the new deployment needs another install name. Reusing the name replaces the existing stack's containers and can overwrite its files.